**Reference briefing: the SKILL.md file for plan-zoom-integration**

*Location.* The file is `partner-built/zoom-plugin/skills/plan-zoom-integration/SKILL.md` in Anthropic's knowledge-work-plugins GitHub repository, where it belongs to the partner-built Zoom plugin for Claude.

*Frontmatter.* The block of settings at the top of the file reads:

```yaml
---
name: plan-zoom-integration
description: Turn a Zoom integration idea into an implementation plan with architecture, auth, and delivery milestones. Use when you need a practical build plan, phased delivery sequence, risk list, and next-step recommendation.
argument-hint: "<what you want to build>"
user-invocable: false
---
```

The description states both the job of the skill, which is converting an integration idea into a plan, and the occasions for using it.

*Usage.* The body of the file documents a slash-style invocation:

```text
/plan-zoom-integration $ARGUMENTS
```

The argument hint describes the expected input as "<what you want to build>". Although this usage line is documented, the frontmatter sets `user-invocable` to `false`.

*Deliverable.* The skill asks Claude to produce five things:

- an architecture summary;
- the Zoom products and APIs required;
- an auth and scope checklist;
- delivery phases;
- risks, open questions, and the immediate next action.

*Cross-references.* A note near the top of the file directs readers to CONNECTORS.md if they meet unfamiliar placeholders or need to check which tools are connected. At the bottom, four related skills are listed: start, setup-zoom-oauth, build-zoom-meeting-app, and build-zoom-bot. The plugin's README presents all four as slash workflows implemented as skills under `skills/`.